**Q: I want Claude to decide how hard to work, so I plan to send `"effort": "adaptive"` in the Messages API. Is that right?**

No, don't pass `adaptive` there. In the Claude API, `adaptive` names a thinking mode, the one in which Claude determines when and how much to think. It isn't an effort level. The `effort` parameter takes a level such as `low`, `medium` or `high`, and it sets how much work goes into the full response. A correct request with the Python SDK looks like this:

```python
import anthropic

client = anthropic.Anthropic()

response = client.messages.create(
    model="claude-opus-5-6",
    max_tokens=4096,
    messages=[{"role": "user", "content": "Compare REST and GraphQL for a mobile backend"}],
    output_config={"effort": "medium"},
)
```

When adaptive thinking is in use, the effort level you choose steers how frequently and how deeply Claude thinks.